**Does rewriting or clearing conversation history hurt my prompt cache hit rate, and by how much?**

It cost about ten points in Anthropic's long issue-triage runs on Claude Sonnet 5. With no context lever, 95% of prompt tokens were read from the cache. That share dropped to 85% with context editing, and also to 85% with the prune, a step that rewrites oversized search results.

The prune runs break down further: 89% of prompt tokens were cache reads on the first request after a task boundary, and 81% on the remaining requests.

Equal cache shares did not mean equal bills. Against the $1.09 USD baseline run, which had prompt caching and input trimming on, the prune cost 39% less while context editing cost 4% more.